**Why members must sign in to a tunneled MCP server (Claude Enterprise)**

*People keep asking why they have to log in to our internal MCP server one by one. Did I misconfigure the tunnel? Enterprise Managed Auth is supposed to connect them automatically.*

Individual sign-in is the expected behavior. Auto-connect with Enterprise Managed Auth doesn't work through a Claude Enterprise MCP tunnel. For a server reached through a tunnel, each member signs in to the MCP server with OAuth. Tell members to expect that step when you roll the server out. One related detail for planning: if you add a route on the tunnel for an OAuth authorization server, it counts toward the tunnel's maximum of 100 routes.